# Troubleshooting: a registered Claude Code marketplace stopped loading

**Symptom.** A plugin marketplace and its plugins no longer load. In Claude Code v2.1.282 or later, `claude plugin list` and `/plugin` show:

```
Claude Code refuses the marketplace name "<name>"
```

**Cause.** The marketplace's name imitates an official one. Check the name for these patterns:

- It impersonates an official marketplace, as `official-claude-plugins` and `claude-plugins-v2` do, or it contains any non-ASCII character. The error for this case is `Marketplace name impersonates an official Anthropic/Claude marketplace`.
- It contains a control character or a bidirectional-formatting character. Such a name additionally reports `Marketplace name cannot contain control or bidirectional-formatting characters`.
- It respells a reserved name with a trailing dot, or with a symbol other than an underscore where a hyphen belongs, so that `claude.code.plugins` matches `claude-code-plugins`. Claude Code has checked this since v2.1.280. A marketplace registered that way stops loading, and a new attempt to add one fails with `is another spelling of "<reserved>", a reserved marketplace name`.

**Fix.** The refusal message directs you to remove the marketplace. Removal reaches beyond the registration: it uninstalls the marketplace's plugins and deletes their data, options, and secrets where it can.

**If the marketplace is declared inline in a settings file,** the order of operations matters. The message instructs you to rename the entry first and remove the old name afterward. Claude Code v2.1.292 and later list the individual steps in the message itself.